Auto-paginating iterators come with every list response in the Anthropic PHP SDK. List methods in the Claude API are paginated, meaning that results arrive in pages, and the iterator requests successive pages on your behalf so that your code never asks for them manually. In this example, `pagingEachItem()` walks through message batches across pages:

```php
$client = new Client();

$page = $client->beta->messages->batches->list(limit: 20);

foreach ($page->pagingEachItem() as $item) {
    echo $item->id, PHP_EOL;
}
```